**Spinner logic for my app: when should it show and when should it hide, going by Claude Managed Agents session status?**

Show it on `running`, which means the agent is actively doing work. Hide it on `idle`, which means the agent has finished its current task and is awaiting input.

Expect it to come back. When an `idle` session receives a new event, such as a follow-up `user.message`, the agent transitions to `running`, then returns to `idle` when it is done. Check the `stop_reason` attached to the `idle` status as well, because `idle` also covers a session blocked on a `user.tool_confirmation` or `user.custom_tool_result`, or paused at its budget cap.